**Enabling the Slack connector**

The Slack connector, which lets Claude in claude.ai search Slack channels, direct messages, and files on Team and Enterprise plans, is enabled in two stages. An Owner turns it on once for the organization at **Organization settings > Connectors** in claude.ai (claude.ai/admin-settings/connectors). After that, each member connects their own account. The Claude app in Slack should be installed in the workspace before the Owner's step.